**When Claude Code picks up an interrupted turn, what does it actually say to the model? I'd like to word it myself.**

The default message is `Continue from where you left off.`, and the environment variable `CLAUDE_CODE_RESUME_PROMPT` replaces it:

```bash
export CLAUDE_CODE_RESUME_PROMPT="Check the repository state, then finish the task."
```

Claude Code sends this continuation message in two situations. One is when `CLAUDE_CODE_RESUME_INTERRUPTED_TURN`, the variable that automatically resumes a session that ended mid-turn, continues the turn instead of resending its prompt. The other is when you resume a deferred tool call with the `-p` flag. Setting the variable to an empty string doesn't remove the message; Claude Code falls back to the default text.